**Saying "outcome unknown" to the agent**

Some work vanishes with a restarted process, and the honest reply for a call you had recorded is an error result. In Python, for a Claude Managed Agents session with async tools, where `call_id` is the recorded ID:

```python
client.beta.sessions.events.send(session.id, events=[{
    "type": "user.custom_tool_result",
    "custom_tool_use_id": call_id,
    "content": [{"type": "text", "text": "Client restarted; the outcome is unknown"}],
    "is_error": True,
}])
```

Where the real result becomes available, send that instead. Since memory of handled events is wiped and answered calls remain in the session history, each start must first be checked against your own record.